**Why a streamed reply can start with a blank screen**

An interface that streams from the Claude API can still sit empty at the start of a reply when thinking is on. The reasoning comes before the answer, and by default the API does not send it to the client. To have users see the model working, request a readable running summary with `thinking: {"type": "adaptive", "display": "summarized"}`. The blank period comes from the `display` field of `thinking`, whose default value is `"omitted"`.